**One vault, several keys, separate host lists**

Picture a vault in Claude Managed Agents (beta) holding a key for a shipping service and a key for a weather service, both as environment variable credentials. The shipping key should be tied to the shipping hosts alone, the weather key to the weather hosts alone, and both should be placed in request headers and nowhere else. Per credential, `networking` set to `limited` handles the hosts, while `injection_location` handles the placement.